Blank fields at the start of streamed reasoning are expected in the Claude API. A thinking block opens in `content_block_start` with `thinking` and `signature` both set to `""`, and `thinking_delta` events come next. One more delta arrives before `content_block_stop`:

```sse
event: content_block_delta
data: {"type":"content_block_delta","index":0,"delta":{"type":"signature_delta","signature":"EqQBCgIYAhIM1gbcDa9GJwZA2b..."}}
```

The SDK's helper for building the final message ensures that every block retains the value delivered by this single event, `signature_delta`.